**Fonts, legibility and orientation in PDFs for Claude**

Fonts, legibility and orientation are three document qualities covered by the best practices for PDF support in the Claude API. Use standard fonts. Make sure that the text is clear and legible. Rotate pages to their proper upright orientation before sending. Each page reaches the model as an image alongside its extracted text, and meeting these three conditions helps produce optimal results.